The author of a test-writing tool has built a relay by hand: her code pauses a fast model, copies the conversation to a larger model, and pastes the suggestions back. A counter of her own limits how often that happens.

On the Messages API, the advisor tool (beta) replaces the relay. The executor, set in the top-level `model` field, consults an advisor model mid-generation, and Anthropic runs the advisor server-side. She enables it by adding a tool of type `advisor_20260301`, with the advisor model, to the request's `tools` and sending the beta header `advisor-tool-2026-03-01`. This excerpt shows only the model and type fields:

```json
{
  "model": "claude-sonnet-5-5",
  "tools": [
    {"type": "advisor_20260301", "model": "claude-opus-5-5"}
  ]
}
```

The Messages API tool also takes `max_uses`, `max_tokens` and caching options. Guidance arrives in an `advisor_tool_result` block, and the executor continues with the task.